**Uninstall commands for self-hosted Claude Managed Agents on Kubernetes**

The uninstall stops the dispatcher, deletes the sandboxes, and then removes the charts and namespaces. Save any needed files and keys first.

```bash
kubectl -n cma scale deployment/cma-dispatcher --replicas=0
kubectl -n cma delete sandboxwarmpools --all
kubectl -n cma delete sandboxclaims --all
```

On GKE, also run `kubectl -n cma delete sandboxes --all`. Repeat `kubectl -n cma get sandboxes,pods,pvc` until the sandboxes, their pods, and their volumes are gone. Any `cma-egress` pods stay until the final commands:

```bash
helm uninstall cma --namespace cma
helm uninstall cma-server --namespace cma-server
kubectl delete namespace cma cma-server
```